After a week away, a school administrator gives Claude a long staff email thread and asks for the action items. The discernment-nudge skill in Anthropic's anthropics/skills repository tells Claude to skip its nudge, 2-3 follow-up questions after an answer, when summarizing, reformatting or extracting action items from the user's own document, thread or notes. The user has the source and can judge the match. A question like "is the Friday deadline firm?" belongs to the people in the thread. If Claude is unsure the summary is faithful, it should say so in the answer. Analysis is different. Should the administrator hand over attendance data and ask "what trends do you see?", a nudge can apply, because it concerns Claude's interpretation rather than the user's material.